**Web search and web fetch: one pitfall in common**

Web search and web fetch are server tools on the Claude API that carry an identical prompt caching risk. Enabling either one invalidates the system cache and the messages cache, and disabling either one does the same. In the prefix hierarchy `tools` → `system` → `messages`, those are the second and third levels. An application that relies on a cached system prompt and cached history avoids this invalidation by leaving each tool consistently on or consistently off.